`client.organization.workspaces.members.add(workspace_id, **params)` adds a member to a workspace in the Anthropic Python SDK. It sends POST /v1/organizations/workspaces/{workspace_id}/members and returns a `WorkspaceMember`. Its companion, `client.organization.workspaces.members.list(workspace_id, **params)`, sends GET on the same path and returns `SyncPage[WorkspaceMember]`. In the code, `client` is the SDK client and `params` holds the request's keyword parameters.

```python
member = client.organization.workspaces.members.add(workspace_id, **params)
page = client.organization.workspaces.members.list(workspace_id)
```